**Can I leave the end date off a per-project report?**

*I thought the end of the range was always optional. My Java client groups a Usage and Cost Analytics API report by project, and it began failing after I set a bucket width.*

For requests that group by project or project tag, `ending_at` becomes required in two cases. One is when the request sets `time_bucket_width`, which is what you did. The other is when it groups by another dimension, such as `model`; `cost_type` and `token_type` don't count as another dimension.

In Java and PHP the parameters are `endingAt` and `timeBucketWidth`, and in C# and Go they're `EndingAt` and `TimeBucketWidth`. Set `endingAt` alongside your bucket width. These reports are in beta under the header `analytics-usage-cost-2026-08-24`.